**Closing the desktop gap after disabling MCP**

An administrator disabled MCP for Claude Code with an empty-map `managed-mcp.json`, but a user's local Code tab session in Claude Desktop still has the MCP servers that user added to the desktop app. The empty file alone doesn't stop them. Leave `desktopMcpServersListScope` at anything other than `"off"`, and place two values in the location Claude Desktop reads its lists from: `allowManagedMcpServersOnly` set to `true`, and `allowedMcpServers` set to the empty list `[]`.